**Beta Service terms for signing in with Claude**

"Beta Service" is the label Anthropic gives to signing in with Claude, the option that lets people use a Claude account to sign in to a developer's application. The label means prerelease software. Anthropic provides it under the developer's agreement with Anthropic, for example the Commercial Terms of Service, together with the Service Specific Terms. While the beta lasts, the endpoints, the parameters, and the behavior are all subject to change, and the feature might not be suitable for production use.